`dcf-model` belongs to the Pitch Agent plugin on the Claude marketplace and creates DCF (Discounted Cash Flow) models for equity valuation. The plugin's listing says that it retrieves financial data from SEC filings and analyst reports. It also builds cash flow projections with a calculation of WACC, the weighted average cost of capital.